Does your model gateway forward the `thinking.block_binding` field and the `thinking-binding-controls-2026-08-01` beta? If so, a self-hosted Claude Managed Agents server on the `gateway` provider should be told to send them, because by default it doesn't. Only the `gateway` provider starts at `false`; otherwise the default is `true`. For a gateway that uses `format: anthropic-messages`, the only gateway format where this is available, the setting to switch on is `inference.thinking_binding` (`CMA_INFERENCE__THINKING_BINDING`).